A junior structurer wants to price an option on an index future but does not know which contract types, maturities and strikes are available for that underlying.

The `/analyze-option-vol` command handles this lookup itself. It is part of the LSEG Financial Analytics Plugin in Anthropic's anthropics/financial-services repository, and its third step, "Discover Option Templates", calls `option_template_list` for the underlying. From the result it identifies the available option types, expiries and strikes.

This step comes after the volatility surface is generated and before pricing. Only once the templates have been listed does the command move to step four, where it calls `option_value` with the underlying, strike and expiry. For an underlying such as "ES@RICROOT", written in the RICROOT format that the command uses for futures, the available choices are therefore known before any premium is calculated.